**Code review: a follow-up question sent without its conversation**

This review concerns notebook code that uses `research_agent/agent.py`, the Python module from the Claude Cookbook recipe "The one-liner research agent" (September 12, 2025), built on the Claude Agent SDK.

Submitted code:

```python
from research_agent.agent import send_query

result1 = await send_query("What is Anthropic? Only do one websearch and be concise")
result2 = await send_query("What are some of their products?")
```

**What is fine.** The import is correct, and so is the first call. A bare `await send_query(...)` is the form for an independent question, and the module takes care of activity display, context reset and result visualization internally.

**What needs to change.** The second question is not independent. "Their" has a meaning only in light of the exchange about Anthropic, yet the call is written like a standalone query. Passing `continue_conversation=True` tells `send_query()` to reuse the same conversation:

```python
result2 = await send_query(
    "What are some of their products?",
    continue_conversation=True,
)
```

**What the recorded run looked like.** When the recipe sent this follow-up with the flag, the activity log showed a "Thinking..." line and then the rendered result, with no new call to the `WebSearch` tool. That log is the record of one run. The notebook's setup defines `MODEL = "claude-opus-5-5"`, and its `send_query()` calls name no model.

**If you work with the SDK directly.** The same concern decides which SDK interface to pick. `ClaudeSDKClient` keeps conversation state across queries, so it is preferred over the stateless `query()` for multi-turn investigations that build on prior findings, for refining research step by step, and for complex analysis that needs its context sustained.